**Someone on my team mentioned an "offline reviewer" for Claude Managed Agents. Where's the toggle for that?**

It's a job that you run yourself, and it's optional. The idea is an offline review job that reads the events of each session in Claude Managed Agents (beta), which lets a reviewer go through every transcript after the work has happened.

The recommended pattern is to run the job on a schedule and review each session that went idle or terminated. Because transcripts persist until you delete them, order your housekeeping so the review reads a session's events before your cleanup deletes that session. Treat the review as an addition to limits such as restricted networking and tool permission policies.